**Briefing: support, creative review and internal operations on macOS**

*Subject.* The last three application scenarios that the Zoom plugin describes for the Zoom Video SDK on macOS. The plugin is a partner-built Claude plugin for planning, building and debugging Zoom integrations, and it is found in the anthropics/knowledge-work-plugins GitHub repository.

*Support command center (scenario 3).* This is a desktop app for agents. Its workload is escalation sessions at high volume, and it integrates with an organization's internal case/ticket panels.

*Creative studio review rooms (scenario 4).* Two capabilities define these rooms: high-quality video previews on the desktop and remote collaboration. Controls are role-based, and three roles are named, which are speakers, producers and reviewers.

*Internal operations and runbooks (scenario 5).* Here the sessions are controlled ones, held for incident response and for executive communications. Detailed telemetry is integrated into the application, and so are recovery procedures.

*What separates them.* Each description puts its emphasis in a different place. For the support command center, the distinguishing traits are session volume and the link to case and ticket panels. Creative studio review rooms stand out for preview quality and for controls that depend on a person's role. The internal operations scenario is the only one of the three to mention telemetry or recovery. Integration is named in two of them: the support app integrates with internal panels for cases and tickets, while the operations scenario has telemetry and recovery procedures integrated.